**From a token-returning function to a working Python client**

Given a Python function that returns an Entra access token string inside an AKS (Azure Kubernetes Service) pod, four identifiers complete the setup for the Claude API: federation rule, organization, service account and workspace. Here they come from environment variables. The class that bundles them with the function is `WorkloadIdentityCredentials`, imported from `anthropic`.

```python
import os

import anthropic
from anthropic import WorkloadIdentityCredentials

credentials = WorkloadIdentityCredentials(
    identity_token_provider=fetch_entra_token_via_federation,  # returns the Entra token
    federation_rule_id=os.environ["ANTHROPIC_FEDERATION_RULE_ID"],
    organization_id=os.environ["ANTHROPIC_ORGANIZATION_ID"],
    service_account_id=os.environ["ANTHROPIC_SERVICE_ACCOUNT_ID"],
    workspace_id=os.environ.get("ANTHROPIC_WORKSPACE_ID"),
)
client = anthropic.Anthropic(credentials=credentials)

message = client.messages.create(
    model="claude-opus-5-6",
    max_tokens=1024,
    messages=[{"role": "user", "content": "Hello from Azure"}],
)
print(next(block.text for block in message.content if block.type == "text"))
```